No code had changed in the nightly job at a meal-kit company, yet it began failing with 403 whenever it asked for the cases Anthropic had sent. The one recent event was administrative: the company's organization on Claude Platform had joined a parent organization.

That event is the cause. Console Admin API keys created before an organization joins a parent lose their access to the Safety Cases API, the beta part of the Compliance API that lists, reads, and responds to Safety Cases.

The fix is to have an organization admin create another Console Admin API key, which needs no scope selection. Set `ANTHROPIC_ADMIN_KEY` to it and list Safety Cases again; a 200 confirms access even if the list is empty. Delete any keys that are no longer needed. The new key reaches only its own organization's Safety Cases, despite the parent.